**Q: I put my login in a `findings` list in our Claude Approvals policy and resolved the thread, but the finding stayed open. What should I check?**

Start with the rule that holds the `findings` key, which says who may close the findings that a classifier reports as review threads. To choose who can close them, that rule has to meet three conditions:

- It omits the `if` key.
- It covers the finding's file.
- It's in the policy file that decides for that file.

Then look at the other rules in `.claude/approvals.yml`. A person's resolve alone closes a finding only if every list that applies to that file includes them, so appearing in one list isn't enough when another applicable list leaves you out.